**Hi! My overnight Rust job sends lots of requests to Claude, and it should shut down cleanly in one case: when we've hit an enforced spend limit. Does the error carry something exact that I can test?**

It carries an error code. In the Claude API Rust SDK (beta), an API error has an `error_code()` method, and you compare its result with a value of `anthropic::error::ErrorCode` to recognize one particular failure. For your case the value is `EnforcedSpendLimitReached`, wrapped as `Some(&...)`:

```rust
use anthropic::CallError;

match client.messages().create(params).await {
    Ok(message) => println!("{}", message.text()),
    Err(CallError::Api(error))
        if error.error_code() == Some(&anthropic::error::ErrorCode::EnforcedSpendLimitReached) =>
    {
        eprintln!("Spend limit reached: {error}");
        return Ok(());
    }
    Err(error) => return Err(error.into()),
}
```

Test the code, not the message text.